`build-zoom-rest-api-app` is the Zoom REST API reference skill in the partner-built Zoom plugin, found at `partner-built/zoom-plugin` in Anthropic's `anthropics/knowledge-work-plugins` repository. It lists Zoom's rate limits as per-account and shared across all apps. The limits are given in three categories, Light, Medium and Heavy, and they depend on the plan. Free plans get 4/sec Light, 2/sec Medium and 1/sec Heavy. Pro plans get 30/sec Light, 20/sec Medium and 10/sec Heavy. Business+ plans get 80/sec Light, 60/sec Medium and 40/sec Heavy.